A genealogy app offers three buttons, "quick look," "careful," and "exhaustive," for piecing together family trees from transcribed parish records. The developer is wiring them to Claude Fable 5.2 and plans to switch reasoning off for the first button and ration it for the others.

Claude Fable 5.2 doesn't work that way, because adaptive thinking is always on. Thinking depth is set with the effort parameter, which accepts five levels on this model: `low`, `medium`, `high`, `xhigh`, and `max`. The API default is `high`. Each button can map to one effort level.

The `thinking` parameter stays the same for all three buttons. Either omit it or send:

```json
"thinking": {"type": "adaptive"}
```

Sending `{"type": "disabled"}`, or `{"type": "enabled"}` with `budget_tokens`, returns a 400 error on Claude Fable 5.2.